**Using Microsoft Foundry in Claude Code behind a gateway that adds `Authorization`**

A proxy or gateway in front of Microsoft Foundry may inject its own `Authorization` header. For that setup, Claude Code can send requests with no Azure credential while leaving intact an `Authorization` header that you provide, such as one in `ANTHROPIC_CUSTOM_HEADERS`. The variable that enables this is `CLAUDE_CODE_SKIP_FOUNDRY_AUTH`. It has no effect while `ANTHROPIC_FOUNDRY_API_KEY` or `ANTHROPIC_FOUNDRY_AUTH_TOKEN` is set, so leave both unset when relying on it.